**An open MCP connection is not a session**

An open connection in the Model Context Protocol (MCP), such as a STDIO process, is not a conversation or a session under specification 2026-07-28. Clients may interleave unrelated requests on the same transport. A server must not treat the identity of a connection or process as a proxy for conversation or session continuity. This follows from MCP being stateless: each request contains all the information needed to process it, and state spanning requests is referenced by an explicit identifier.